**Q: How does the `k12-lesson-differentiation` skill have Claude set up the Design canvas, and what happens if that fails?**

In Anthropic's k12-teacher-skills repository, the skill tells Claude to create the canvas from the Design type with just the lesson title and write the artboards (the individual printed pages) afterwards. The canvas is skipped if no document became Design pages. The reply returns the canvas link and the Design type's own instructions, which Claude then follows for writing canvas data and formatting each artboard. Reading and writing that data may need a second tool, which Claude should load before deciding it can't write. If the canvas can't be created or written to, every document becomes a Word file using `rendering/docx.md`, and Claude doesn't mention a canvas.